A team building an inventory-forecasting tool runs on Claude Platform on AWS. Its developer wants to pull audit records into a reporting job and, following a colleague's notes from a different setup, keeps looking for a special `sk-ant-` key to paste into the job's configuration.

The records come from the Compliance API, and on this platform the call is not authenticated with a key. On Claude Platform on AWS, the Compliance API is called with the platform's credentials instead. The same rule holds on Claude Models on Google Cloud (Anthropic managed).

The colleague's notes describe setups that use a Compliance Access Key (`sk-ant-api01-...`) or an Admin API key (`sk-ant-admin01-...`) for `/v1/compliance/*`. The developer can drop that step and configure the reporting job to authenticate with the credentials of Claude Platform on AWS.